The JFrog plugin for Claude Code, according to its listing, ensures that the MCP tools an agent uses are controlled through the JFrog AI Catalog. The AI Catalog enforces centralized allow and block policies across all agent activity. Combined with artifact consumption through Artifactory, this gives an organization a single point of control over two things: the artifacts flowing through its pipelines and the tools its agent is allowed to use.